Having just revised her forecasts after a company's results, an industrials analyst must now work out what the shares are worth on the new numbers. Step 10 of the earnings-analysis skill's workflow, found in the earnings-reviewer plugin of Anthropic's financial-services repository, updates valuation on the basis of the updated estimates and lists four actions.

The DCF, or discounted cash flow valuation, is recalculated using the updated cash flows. Comparable company multiples are updated, on the condition that the peer group has reported. A new fair value is then determined. The final action is to decide whether the price target changes.

The condition on peers matters in her case: if the companies she compares against have not yet released their own results, the multiples update does not apply, while the DCF recalculation still uses her revised cash flows.